**Q: If I hook FreshBooks up to Claude, it can fix a wrong invoice for me too, right?**

No. The FreshBooks connector for Claude is read-only. It answers questions about your business, but it does not make changes on your behalf, so correcting an invoice is outside what it does. It can retrieve invoice information with tools such as `accounting__get_invoice` and `accounting__list_invoices`, and every tool it lists is named as a "get" or a "list" operation. Your financial data also stays exactly where it is. The Claude marketplace listing for FreshBooks describes Claude's role as helping you make sense of that data faster.